Adaptive thinking, where Claude determines whether and how long to think on each request, works with these Claude Platform model IDs, grouped by family:

* Opus: `claude-opus-5-6`, `claude-opus-5-5`, `claude-opus-5`, `claude-opus-4-8`, `claude-opus-4-7`, `claude-opus-4-6`
* Sonnet: `claude-sonnet-5-6`, `claude-sonnet-5-5`, `claude-sonnet-5`, `claude-sonnet-4-6`
* Haiku: `claude-haiku-5-5`
* Fable: `claude-fable-5-2`, `claude-fable-5-1`, `claude-fable-5`
* Mythos: `claude-mythos-5-2`, `claude-mythos-5-1`, `claude-mythos-5`, `claude-mythos-preview`

Opus has the most entries, with six, and Haiku has one.